`X-Zoom-App-Context` is an HTTP header that Zoom sends when it loads the frontend of a Zoom App, a web application running in the Zoom client's embedded browser. The header is encrypted and holds user and meeting context. According to the architecture reference in the partner-built Zoom plugin, which is part of Anthropic's knowledge-work-plugins repository, it allows the app's backend to identify the user without OAuth.